**`claude plugin disable` for a scaffolded Claude Code plugin**

`claude plugin disable`, run in your shell, stops Claude Code from loading a plugin that `claude plugin init` scaffolded. Give it the ID that `claude plugin init` printed:

```bash
claude plugin disable my-tool@skills-dir
```

The part after `@` is where a marketplace name would go. It reads `skills-dir` here because this plugin comes from your skills directory, `~/.claude/skills/`, and not from a marketplace. Deleting the plugin's directory is the other way to stop it from loading.